# Design note: prompt caching for a cited document assistant on the Claude API

**Context.** The assistant answers questions about product manuals through the Messages API. Each request has tool definitions, a system prompt and a user turn containing the manuals as document blocks. Answers use citations, which point back to those documents. Prompt caching should let repeated requests reuse this prefix.

**What we can cache.** Tool definitions in the `tools` array and content blocks in the `system` array are cacheable. Inside `messages.content`, text is cacheable in user and assistant turns, images and documents in user turns, and tool use and tool result blocks in both kinds of turn. Any of these can be cached automatically or through a `cache_control` marker on the block.

**Decision 1: mark the documents.** A citation is a sub-content block, meaning it sits inside a top-level block, and sub-content blocks cannot be cached directly. We cache the top-level document blocks that the citations reference.

**Decision 2: never rely on an empty block.** Empty text blocks cannot be cached, so a blank placeholder cannot serve as the marker position.

**Decision 3: keep citations enabled throughout a conversation.** The cache is a hierarchy of `tools` → `system` → `messages`, and a change at one level invalidates that level and every later one. Switching citations on or off modifies the system prompt. The tools cache survives, but the system and messages caches are lost, and the manuals are in the messages level. A web search toggle has the same effect for the same reason. A switch between `speed: "fast"` and standard speed also invalidates system and messages.

**Decision 4: treat tool definitions as fixed.** Editing a tool's name, description or parameters invalidates the entire cache.